**Q: So I sat on my content calendar for weeks before approving it, which is my fault, I know. Some of those dates must be behind us now. What is Claude supposed to do with them when it puts the posts into HubSpot?**

The canva-creator skill in Anthropic's Small Business plugin tells Claude to check first. Before calling HubSpot's `POST /social/posts`, Claude is to compare each post's `scheduledAt` value (its scheduled time) against the current UTC time. If any date has passed, Claude surfaces it and asks you whether to skip the post or reschedule it. The skill's sample wording is: "The post scheduled for April 30th has already passed. Should I skip it, or reschedule it to next week?"

The skill's gotchas file gives the reason for the check: HubSpot rejects a post whose `scheduledAt` is in the past with a validation error.